Claude Code in the desktop app runs on the user's computer and keeps folders and history there. It is the option for Pro, Max, and Ultra users who want new tasks to run only on their own machine. Claude Cowork does not fill that role on these plans, because its new tasks run in the cloud and no setting changes where they run.